Compaction on the Claude API, currently in beta, shrinks a growing conversation by summarizing its earlier context. The summary is produced automatically and on the server once input tokens reach the compaction trigger, whose default is 150K. Supported models are Fable / Mythos 5/5.1/5.2, Opus 4.6+ and Sonnet 4.6+. When it fires, the response contains a `compaction` block that the application has to pass back on later requests.